Developers who prefer JavaScript to curl can still fetch the GitHub identity token that Workload Identity Federation exchanges for a short-lived Claude API access token. The script below asks for a token with the audience `https://api.anthropic.com` and stores it at `/tmp/gha-jwt`:

```javascript
const fs = require('fs');
const token = await core.getIDToken('https://api.anthropic.com');
fs.writeFileSync('/tmp/gha-jwt', token);
```

It runs as the `script` input of a GitHub Actions step that uses `actions/github-script@v8`, in a job with the `id-token: write` permission. The call that retrieves the token is `core.getIDToken(audience)`.